**Is the sandbox fixed when I define the agent? I'm using Claude Managed Agents on Amazon Bedrock and assumed Anthropic hosts it.**

Neither assumption holds. The agent's built-in tools, called its agent toolset, run in a sandbox that you choose for each session, not once per agent. That sandbox is either in your own AWS account or on your own machine.

With the AWS account option, Amazon Bedrock AgentCore Runtime runs the built-in tools and gives each session a container of its own. You make the choice at session creation by setting `environment_id` to the sandbox's Amazon Resource Name (ARN): your AgentCore Runtime or one of its endpoints, or your Amazon Bedrock project's self-hosted environment. Claude Managed Agents on Amazon Bedrock is a beta that AWS operates.